**Q: I've got Ubuntu running under WSL 2 on my Windows PC. Simplest way to let Claude Science run code there in a sandbox?**

Use remote control, the connection method where you run one command on the machine. Go to claude.ai/science, select **Add compute** under **Remote compute**, and copy the command. Run it in the Ubuntu terminal of Windows Subsystem for Linux (WSL 2), sign in with the same Claude account and organization, and answer the setup questions. Connected this way, code runs in a sandbox that limits which files and sites it can reach.

The connection depends on that terminal, so leave it open. After a restart, run the command again.